Which content goes to the AI security server, and how should failures be handled? A Claude Enterprise organization answers both questions itself. The server is an HTTPS service, operated by the organization or its security vendor, that returns an allow or deny verdict before inference. Besides making those two choices, the organization can set the server up, test it, and enforce its verdicts. All of these tasks are part of configuring Inference hooks, which only an Owner or Primary owner can do.